# Compliance API scopes and the endpoints they open

A scope is a permission attached to a key. In Anthropic's Compliance API, each endpoint family checks the calling key for a particular scope, and the type of key determines which scopes it can hold.

`read:compliance_activities` is the Activity Feed scope. The feed logs who did what in an organization and when. An organization admin obtains this scope by creating a Console Admin API key in Claude Console, under one timing condition: the Compliance API has to be enabled for the organization at the moment the key is created. A key created while the API is off lacks the scope.

Two further read scopes guard the content and directory endpoints:

| Scope | What it reads |
| --- | --- |
| `read:compliance_user_data` | Chats, files, projects, project attachments, sessions, users, group members |
| `read:compliance_org_data` | Organizations, roles, groups, effective organization settings |

The split runs through groups: the groups themselves are organization data, while their members are user data. An integration that lists groups and then lists the people in them touches both families. Deleting user data requires `delete:compliance_user_data` on the key in addition to the read scope.

Only a Compliance Access Key can carry these content and directory scopes. The primary owner or an organization owner creates that key in claude.ai, and it is the route to full access: the Activity Feed together with chats, files, projects, sessions, users, organization metadata and organization settings. When a Console Admin API key calls a content or directory endpoint, the response is a 403 whose message names the scope that the endpoint family requires.